Roles, such as `developer` and `user` in self-hosted Claude Managed Agents, have a narrow reach. They limit the requests that a caller makes with their own token and nothing more. Code that an agent runs is outside that limit: it can call the server with any credential that its sandbox holds. What such code can do on the server depends on the credentials left in the sandbox.